Three things cost nothing in one Claude marketplace plugin for voice-matched writing: capturing the user's voice, receiving a voice card, and scoring text. Full ghostwriting, by contrast, requires the Pro tier. This split between free features and Pro is how the listing for Idiolect describes its pricing.